Where did the section for customer-managed encryption keys (CMEK) go in the Claude Console? The first check is a dropdown menu. Go to the Data retention page, open the menu at the top of that page, and pick **Organization**. Then look again for the section, which is titled **Encryption keys**. Should it remain hidden, the remaining explanations are a role that doesn't include it or an organization without CMEK turned on.